**Q: Claude's voice mode is only for chatting, right? It can't actually do anything in my calendar or inbox?**

It can. Since the July 23, 2026 update, voice mode in the Claude apps can act in tools you have connected to Claude. Anthropic gave three examples. If you are running late, you can ask Claude to push a Google Calendar meeting by 30 minutes. A conversation about a client pitch can be turned into a one-pager in Canva. You can also ask Claude to summarize the emails you received today and draft responses to the most critical ones. Claude asks for permission before using a connected tool.